`bundle_credential` is the fixed value of `type` on every Claude Tag Bundle credential object; Java SDK code reads that field with `_type()`. The same object has an `id` starting with `apc_`, a `bundle_id` with the ID of the Bundle, and a boolean `read_only` that equals `true` for a read-only credential. These fields appear in responses from the Claude Tag API, a beta feature limited to Claude Enterprise organizations.